Net asset value calculations run against the books of record, along with the reconciliation of general ledger accounts, are the tasks of one agent template that Anthropic has shipped for Claude. The template is called General ledger reconciler. Within Anthropic's ten pre-built finance agent reference architectures, it shares the finance and operations group with KYC screener, Month-end closer, Statement auditor, and Valuation reviewer.